**How to set up the Linear × Claude Managed Agents quickstart by hand**

This procedure covers the project in `managed-agents/linear` of anthropics/claude-quickstarts, a bridge between Linear issues and a Claude Managed Agent, which is an agent that Anthropic runs for you.

First, gather what the project needs:

- Bun
- the `ant` CLI, version 2.0 or later, installed with `brew install anthropics/tap/ant`
- a public HTTPS tunnel such as ngrok
- admin rights on a Linear workspace
- Anthropic auth, through a one-time `ant auth login` or an API key from platform.claude.com
- `@anthropic-ai/sdk` ≥ 1.0.0

Then run four commands:

```bash
ant auth login                  # or export ANTHROPIC_API_KEY
ant apply agents environments
cp .env.example .env
bun run dev
```

The second command creates the Anthropic-side resources. `ant apply` takes the agent from `agents/linear-assistant.md`, where the frontmatter is the configuration and the prose is the system prompt, and takes the environment from `environments/linear-assistant.yaml`. It displays a plan, creates both resources once you approve, and records their IDs in a lockfile named `claude-lock.json`.

Between the third and fourth commands, follow the local dev checklist in the project's `skill.md` for the Linear half and the webhook half.

You will notice that the claude-quickstarts repository ignores `claude-lock.json`. The reason is that every reader creates their own resources. For a project of your own, the README's advice is the opposite: commit the file.